**First-Pass Privilege Log Review in the litigation-legal Plugin**

A privilege log lists the documents a party withholds from production as privileged. Anthropic's claude-for-legal GitHub repository contains a plugin called litigation-legal, and one of its skills, privilege-log-review, handles the first pass over such a log. The skill makes the obvious privilege calls and flags the hard ones for an attorney; close calls are outside its job. It is invoked as `/privilege-log-review` with a log file or a document set as the argument, and it is meant for requests such as "review the privilege log", "priv log" or "check privilege on these docs", or for a log that needs a quality check before production.

The reasoning behind the design is that a log holds three kinds of entries: those that are obviously privileged, those that obviously are not, and those that need thought. By sorting the first two kinds, the skill leaves all of the attorney's time for the third.

In practice the skill directs Claude to load the review protocol and the privilege log format from this file:

```
~/.claude/plugins/config/claude-for-legal/litigation-legal/CLAUDE.md
```

Each entry is then placed in one of the three categories, with a reason given for any flag, and the output is a reviewed log carrying those flags. An attorney reviews all of them before production. The skill states the rule directly: "This is first pass. Attorney reviews every flag. No exceptions."

The skill also governs the authority cited for a privilege call. It names a failure mode, the "misgrounded citation", in which the cite is real and the passage is real but the passage does not support the proposition as stated. Partial support is described as the hardest kind of error, and the instruction is to compare the proposition with the cited text element by element.